**Q: My understanding is that the Zoom plugin's Flutter video flow is meant for apps that just drop in the standard Zoom meeting screen. Is that right?**

No, it targets the opposite situation. The Flutter Video Sessions use case in the partner-built Zoom plugin for Claude applies when you need full control over UI/UX rather than the Zoom Meeting UI. It lists two other conditions as well. One is that you are building iOS/Android mobile session experiences in Flutter. The other is that you need helper-driven features such as chat, share, recording or transcription. A Flutter app for iOS and Android with its own call layout and in-session chat is an example that fits these conditions.